**Q: I turned on citations for my search results and expected one long answer with footnotes at the bottom. What does the Claude API response actually look like?**

The answer arrives in pieces. The Claude API responds with Claude's answer split into text blocks, and a text block that uses a search result also has a `citations` list. Each citation is therefore attached to the words it supports. For the question "How do I return an order?", one block looks like this in Python form:

```python
{
    "type": "text",
    "text": "You can start a return from the Orders page.",
    "citations": [
        {
            "type": "search_result_location",
            "source": "help.example.com/returns",
            "title": "How to return an item",
            "cited_text": "Start a return from the Orders page. Returns are free.",
            # ...plus a few fields that locate the quote in your search results
        }
    ],
}
```

Here `text` holds Claude's words, and `citations` identifies the article used.